# Pairing session: why the fallback credit loop has three rungs

*Two engineers read a Python SDK handler for fallback credit, the Claude Platform beta (header `fallback-credit-2026-07-01`) that discounts a retry on another model when it sends the refusal's token.*

**Ines:** If most retries redeem the token the first time, why build a ladder?

**Tomas:** For the few that the Claude API rejects with a 400 error. Each rung is simpler than the previous one, so the user can still get an answer.

**Ines:** What are the rungs?

**Tomas:** First, the original messages plus the partial response, with the token. Second, the original messages alone, with the token. Third, the same messages with no token, which we leave off if server tools ran, so they don't run twice.

**Ines:** How is the partial response attached?

**Tomas:** As `[*messages, continuation(response.content)]`:

```python
def continuation(content):
    blocks = [block for block in content if block.type != "tool_use"]
    if blocks and blocks[-1].type == "text":
        blocks[-1] = blocks[-1].model_copy(update={"text": blocks[-1].text.rstrip()})
    return {"role": "assistant", "content": blocks}
```

It discards `tool_use` blocks and trims trailing whitespace only when the final block is text.

**Ines:** And if every rung fails?

**Tomas:** The caller sees it. `attempts` lists the (messages, token) rungs, and `send` wraps `client.beta.messages.create`:

```python
for index, (retry_messages, retry_token) in enumerate(attempts, start=1):
    try:
        response = send("claude-opus-4-8", retry_messages, retry_token)
        break
    except anthropic.BadRequestError:
        if index == len(attempts):
            raise
```

A success hits `break`. An earlier 400 moves to the next rung, and a 400 on the last rung is raised.